For a quick demo of a shopping or merchant agent on anthropics/commerce-agents, the full twelve-question interview can shrink to the role, the language, the domain, and the location of the data, which may simply be a CSV or JSON export. The remaining answers are defaulted and the agent runs in a console shell. Claude reads just `docs/backends.md`, `examples/retail/api/agent_config.py`, and the role's mock, `backend.py`, `types.py`, and `config.py`. Saying "prototype" or "demo" to `/scaffold-commerce-agent` triggers this shortened path, which the command calls the prototype lane.